Should Claude invoke a tool on its own, should the call originate inside a code execution container, or are both acceptable? The Claude API leaves that choice to the tool definition. A call from Claude itself is written as `"direct"`, and a call from the container is written with a code execution caller name such as `"code_execution_20260120"`. One value or both go into the tool's `allowed_callers` list.